**Where do my runnable tools go when I start the C# loop?**

*I've defined two `BetaRunnableTool` objects, `getWeatherTool` and `calculateSumTool`, in the Claude C# SDK. I figured they'd go inside the request params. Is that right, and how do I see the messages?*

They go outside the params. `client.Beta.Messages.ToolRunner` creates the tool runner (beta), which runs tools and manages conversation state for you. Its first argument is the `MessageCreateParams`, and the runnable tools follow as a separate second argument. The messages are then read with `await foreach`. This example uses `Model.ClaudeOpus5_6`:

```csharp
var client = new AnthropicClient();

var runner = client.Beta.Messages.ToolRunner(
    new MessageCreateParams
    {
        Model = Model.ClaudeOpus5_6,
        MaxTokens = 1024,
        Messages =
        [
            new BetaUserMessageParam
            {
                Content = "What's the weather like in Paris? Also, what's 15 + 27?",
            },
        ],
    },
    [getWeatherTool, calculateSumTool]
);

await foreach (var message in runner)
{
    Console.WriteLine(message);
}
```